The deployment pipeline at a dental-supply distributor has exactly one certificate test: if submitting the signing root returns no error, the job passes and Claude's connection to the reorder tools is marked ready.

That test is too weak for an MCP tunnel in Claude Enterprise. A certificate authority (CA) can upload successfully without satisfying every certificate requirement. An intermediate CA shows the gap: it uploads cleanly, and then each request fails when the tunnel has no other CA.

The pipeline should also check any server certificate issued from that CA. Items to examine include a direct signature from a CA that is active on the tunnel, an `AuthorityKeyIdentifier` equal to the CA's `SubjectKeyIdentifier`, a signature of SHA-256 or stronger, a current validity period, and a Subject Alternative Name that covers the routes.